Kenji builds a Model Context Protocol (MCP) tool that provisions test environments. It needs the user to pick a region before the slow work can start, and he is unsure whether to announce the background job while that question is still open.

SEP-2663, the MCP Tasks Extension proposal created on 2026-04-27, covers this combination of multi round-trip requests (MRTR) and task creation. With MRTR the server gathers input by responding with `InputRequiredResult`, for example for elicitation, which asks the user for information. `CreateTaskResult` is the response that hands the call off to asynchronous execution. Servers using both SHOULD resolve all MRTR exchanges synchronously before responding with `CreateTaskResult`.

Kenji's tool asks for the region, waits until every such exchange is resolved, and only then creates the task. The proposal is Final and kept as a historical record; binding requirements are in the current specification.